In its second step, the `/revise-claude-md` command from Anthropic's claude-md-management plugin locates the memory files that could receive a Claude Code session's learnings. It supplies a shell command that searches from the current directory for files named `CLAUDE.md` or `.claude.local.md`, discards error output, and keeps the first 20 lines of results.

```bash
find . -name "CLAUDE.md" -o -name ".claude.local.md" 2>/dev/null | head -20
```